**Q: My plan for dropping our static Claude API key is to delete it in the Console first, so that the service has to use Workload Identity Federation. Sound OK?**

Reverse it. For a switch without downtime, deleting the key comes last.

1. Configure federation (short-lived tokens from your identity provider) in parallel, leaving `ANTHROPIC_API_KEY` in place. Confirm that the federation rule matches your workload's token.
2. Run `ant auth status` inside the workload. The API key still wins here, because it outranks the federation tiers.
3. Unset `ANTHROPIC_API_KEY` wherever it is injected: CI secrets, container environment and shell profiles. Rerun `ant auth status` and confirm that federation now wins.
4. Once the workload is running on the federated token, delete the key on the Claude Console's API keys page, `platform.claude.com/keys/api-keys`.